**Why a 7-day window is used for PayPal transactions**

Asking for 14–30 days of PayPal transactions in one call is the most common trigger for a 429, the rate limit error that PayPal's MCP connector returns aggressively on wide date windows. A narrower request is the remedy: always query a 7-day window that ends today and pass `transaction_status: S`, which means settled transactions only. This diagnosis and fix come from the invoice-chase skill in Anthropic's small-business plugin, where that query is already the default.